**My Claude Code HTTP hook needs a bearer token from my environment. Can I just drop any `$VARIABLE` into a header?**

Header interpolation is supported, but not for arbitrary variables. An HTTP hook, a hook whose `type` is `"http"`, can insert an environment variable's value into a request header such as `Authorization: Bearer $HOOK_TOKEN`. It does so only for variables named in that hook's own `allowedEnvVars` list, so `HOOK_TOKEN` has to appear there.

One more gate may apply. If the `httpHookAllowedEnvVars` setting covers your hook, the variable must also be in that list, merged across settings files. When that setting is unset, the hook's `allowedEnvVars` decides on its own.